An account manager at a tutoring software company gets a call from a school supplier who asks how much Claude activity its account has generated. He has no engineer free and no wish to write a query.

The company offers linked billing (beta), where customers link their Claude Console organization through OAuth and Anthropic bills them directly. For a quick look at one customer, the Claude Console is enough: open the User profiles page and select that customer to see its usage.

He should read the spend figure carefully. It is the platform's spend, meaning only what his company paid on the customer's behalf, for example requests sent as platform-paid. It is not the customer's bill, and the platform never sees what the customer actually pays.